**Q: Do I need ChannelMessage.Read.All for Claude Desktop to see Teams at all, or is Chat.Read enough?**

It depends on what members want. In the Microsoft 365 connector for Claude for Government, `Chat.Read`, a Default permission, lets Claude list and read the member's Teams chats without `ChannelMessage.Read.All`.

Adding `ChannelMessage.Read.All` lets Claude search messages in the member's Teams chats and channels. On Claude Desktop 1.49585.0 or later, it also lets Claude read channel messages.

This permission always requires the **Grant admin consent** step in Microsoft Entra, whatever the tenant's user-consent policy. Sign-in fails for every member while the permission is requested and that step isn't done, so get it approved on the app registration before you select it under **Access** on the Microsoft 365 card.